How much room does a meal plan need? A nutrition app's developer measured typical JSON plans, set the output cap just above that length, and wrote code that gives up on any HTTP error. Both choices need revisiting for Claude Opus 5.6.

With structured outputs (JSON that follows a schema) or strict tool use, a Claude Opus 5.6 response can consume more output tokens than it ends up returning. The cap, `max_tokens` (`maxTokens` in Java and PHP, `MaxTokens` in C# and Go), should be about double the expected output, with thinking counted in that estimate. If the plan and its thinking are expected to total about 2,000 tokens, a value near 4,000 fits.

The error handling needs a retry path too. The Claude API can return 429 and 529 errors when it compiles a JSON output schema, so the app should retry requests that fail with either status.